A bookkeeper at a small design studio wants to tag an assistant in a Slack thread and read its answer in that same thread. The studio's one developer would rather not run a database just to remember which thread asked what.

The Slack × Claude Managed Agents bridge, in the `managed-agents/slack` directory of the anthropics/claude-quickstarts GitHub repository, works this way. It is a stateless webhook bridge. When someone mentions the agent, Slack sends an `app_mention` event, and the bridge creates a Managed Agents session carrying routing metadata (`slack_channel` and `slack_thread_ts`). Claude runs on Anthropic infrastructure until the session goes idle. The `session.status_idled` webhook then reaches the bridge, which retrieves the session, reads the metadata and posts the reply in the thread with `chat.postMessage`.

Because the session's metadata is the only routing state, the developer needs no database and no mapping table.